**Q: What does this mean in Claude Code?**

```text
API Error: 400 Auto mode needs a newer version of Claude Code
```

The Claude API refused a request that Claude Code sent in auto mode, and there are two possible reasons. One is what the wording suggests: your Claude Code version is below the minimum the API accepts. The other is that the request is missing auto mode's server-side check.

The text you pasted is how the message starts, and it covers both causes. Updating Claude Code is the first step. If you are on v2.1.345 or later, consider the second cause, because a gateway may be removing the check.